**Q: I assumed an MCP prompt was limited to a single block of text. Is there any way to set up a back-and-forth exchange instead?**

There is no such limit. A prompt function on a Model Context Protocol (MCP) server returns a list of messages, and those messages are sent directly to Claude. Simple prompts often hold one item, as in this Python return statement, which may be where the impression comes from:

```python
return [
    base.UserMessage(prompt)
]
```

The list can be longer, though. You can include several user messages and several assistant messages to build a more complex conversation flow. In Python, the function's return type is `list[base.Message]`, with `base` imported from `mcp.server.fastmcp.prompts`.